Ten test questions are written, but Hana, who builds a project-management connector, filled in several answers from memory and is unsure they are right. She wants a reliable way to confirm them before anyone runs the test.

The verification process in the MCP Server Evaluation Guide, part of Anthropic's mcp-builder skill, tells the author what to do after creating evaluations. First, examine the XML file to understand its schema. Next, load each task instruction and attempt to solve it yourself, using the MCP server and its tools, to identify the correct answer. Finally, accumulate all the correct answers and replace any incorrect ones in the document. For Hana, that means working through each question with the same tools a model would get, and overwriting any remembered answer that her own solution contradicts.